**Q: My chat UI has a Stop button. I assumed that once a stream starts in the Anthropic TypeScript SDK, I can only ignore the remaining output while the request keeps running. Is that right?**

That assumption is wrong, because streams can be cancelled in two ways. You can `break` out of the `for await` loop that reads the stream, or you can call `stream.abort()`.

On a `MessageStream`, the object returned by `anthropic.messages.stream()`, `.abort()` stops the runner and the streaming request, and it also aborts any in-flight network requests. It is equivalent to calling `.controller.abort()` on the stream's underlying `AbortController`.

```ts
// From a Stop button handler
stream.abort();

// Or from inside the loop, using your own flag
for await (const event of stream) {
  if (userPressedStop) break;
}
```